Who stops a hung command, or refuses a dangerous one, when Claude is working through a shell? The developer's code does. It also launches and holds the shell process. Timeouts, safety checks and the process itself all sit on the application side, and the only part left to Claude is choosing the command. This division of ownership is how the bash tool on the Claude API works, since it is a client tool, one that your application executes.